**Added a pre-warm step, measured no improvement. Our system prompt is short and has the user's name and preferences at the top. What did I miss?**

Your prompt hits both cases where pre-warming the Claude prompt cache brings little or nothing. First, it varies per user. Caching on the Claude API is a prefix match on exact bytes, so a prefix that differs per request or per user leaves nothing shared for a `max_tokens: 0` warm-up call to write in advance.

Second, it's short. When the prefix is small, or below the minimum cacheable size, the penalty for writing it cold is negligible, so there is hardly any latency to remove. Either reason is enough to drop the step. Pre-warming needs a large prefix shared with the real requests.